**Walkthrough: merging sales files with the Claude bash tool**

Data processing is one of the bash tool's common jobs, together with environment setup, development workflows and system automation. In this illustrative run, an application calls `claude-opus-5-6` through the Messages API with the `bash_20250124` tool, and the user asks, "Combine the monthly CSV files and tell me the total line count."

**First response.** It arrives with `stop_reason: "tool_use"` and this `content`:

```json
[
  {"type": "text", "text": "I'll check which CSV files exist."},
  {
    "type": "tool_use",
    "id": "toolu_01A09q90qw90lq917835lq9",
    "name": "bash",
    "input": {"command": "ls *.csv"}
  }
]
```

The application reads `input.command`, runs `ls *.csv` in its own bash session and returns the output in a `tool_result` block. Had the command written an error, stderr would have gone into the same block as stdout.

**Second response.** Suppose this one holds two `tool_use` blocks, which is called parallel tool use. Their inputs are:

```json
{"command": "cat jan.csv feb.csv > combined.txt"}
```

```json
{"command": "wc -l combined.txt"}
```

The count depends on the merge, so sequence matters. The application executes the blocks in the order received, uses one session for both and sends the two results back in a single `user` message. The application keeps one bash process alive across tool calls, and `combined.txt` is still there when `wc` runs, as the working directory and environment variables would be.

**Third response.** After a result, Claude can request another command in the same session or reply with text. Here nothing remains to run, so the response states the line count.